Since launch, nobody has touched the Claude moderation prompt on a dating app's profile bios. Some users now report harmless bios being blocked, and others report abusive ones getting through. The developer's habit is to tweak wording after each complaint, without measuring anything.

A production moderation system built on the Claude API should be evaluated regularly, using metrics such as precision and recall. Content moderation is a classification problem, so these metrics apply directly. Precision is the share of flagged bios that deserved the flag, and recall is the share of violating bios that were caught. Wrongly blocked bios lower precision, and missed abuse lowers recall.

The team can label a sample of bios, compare Claude's decisions with those labels, and track both numbers over time. That data drives iterative refinement of three things: the moderation prompts, the keywords and the assessment criteria.